When a streamed Claude API request written in Ruby relies on a beta feature, the call moves from `client.messages.stream` to the beta namespace and gains a `betas:` list. The full form in the Ruby SDK is `client.beta.messages.stream(..., betas: [...])`. Code that reads the stream can stay as it was, since the helpers are identical on both:

```ruby
# With stream opened by client.beta.messages.stream(..., betas: [...])
stream.text.each { |text| print(text) }
puts stream.accumulated_message.usage.output_tokens
```